**MCP Inspector and server logs for Claude connection failures**

MCP Inspector is a tool for checking an MCP (Model Context Protocol) server: it verifies protocol compliance, exercises the auth flow, and inspects tool schemas. When Claude fails to connect, developers use it together with server-side logging on their own end to diagnose the problem. With the server running, this command lists the advertised tools, with the URL replaced by the server's own:

```bash
npx @modelcontextprotocol/inspector --cli http://localhost:3000/mcp --transport http --method tools/list
```